**Getting a 403 from Claude Models on Google Cloud (Anthropic managed). Is that Anthropic blocking me?**

Not necessarily, since on this platform a 403 can come from Google. Check two things in your Google Cloud project first. One is that the service `claude.googleapis.com` is enabled on the project. The other is that the calling identity has `roles/claude.user` or `roles/claude.admin`. The route matters as well: organization-level routes, whose paths start with `/v1/organizations/`, need `roles/claude.admin`. An identity with only `roles/claude.user` can therefore succeed on ordinary model calls and still be refused on those routes. If the service is enabled and the role is right for the route, move on to the Claude API's general causes of 403 Forbidden.